**Two storage checks before an offline Claude Desktop install on Ubuntu**

About 3 GB of disk goes to the package itself, and a second allowance applies per person: anyone who runs tasks needs the free space given in the system requirements, located in that person's home folder. On a device that several people share for tasks, look at each of their home folders. These two checks apply to the offline `.deb` of Claude Desktop on third-party (3P) for Linux.